**Q: I'm writing my own handler for Claude's browser use tool. Is there a separate "go back" action? And what should happen if Claude asks for `example.com` with no protocol?**

History moves go through `navigate`, a member of the `browser_toolset_20260801` toolset on the Claude API. It takes `url` and an optional `tab_id`, which defaults to the active tab. The `url` is either an `http` or `https` address to load or one of the keywords `"back"`, `"forward"`, or `"reload"`.

Your executor (the application code that runs each call in your browser) should read `example.com` as `https://example.com`. Any other scheme, such as `file:` or `javascript:`, gets an error result. On success, reply with a short acknowledgment, and add a `browser_state` block if the tab's URL or title changed.